Nobody on a screenwriting-app team has an opinion about which Claude model their Go backend should start with, until the product lead asks for "the strongest one available" for a premium plot-analysis mode. Two ids cover both cases in the Claude API Go SDK.

When no particular model has been requested, the recommended default is Claude Opus 5.6, whose id is `"claude-opus-5-6"`. When the request is for Fable, or for the most powerful model, the id to use is `"claude-fable-5-2"`.

```go
model := "claude-opus-5-6"
if premiumMode {
    model = "claude-fable-5-2"
}

params := anthropic.MessageNewParams{
    Model:     model,
    MaxTokens: 16000,
    Messages: []anthropic.MessageParam{
        anthropic.NewUserMessage(anthropic.NewTextBlock("Find the weak points in this three-act outline.")),
    },
}
```

Both ids are ordinary strings, which the `Model` field accepts because `anthropic.Model` is an alias for `string`. Here `premiumMode` is the app's own boolean.